For its returns assistant, an e-commerce vendor is adding a third workspace to its Claude Platform organization. The engineer has sketched a table keyed by merchant and workspace, expecting to register every merchant with Anthropic again for the new one.

That table isn't needed. A user profile, the record that identifies one end customer's Claude API traffic, belongs to the whole organization. The `uprof_` ID that `POST /v1/user_profiles` returned for a merchant works on requests through any workspace in that organization, including the new one. The engineer keeps one ID per merchant and doesn't create a user profile for a workspace.

One exception applies: a workspace that has a different user profile attached. There the merchant's ID doesn't get this organization-wide treatment, and the vendor can't replace or remove that attachment.